# Where the preserved-thinking binding fix is supported

The fix for a thinking block "bound to a different conversation", the 400 error raised when a block fails preserved thinking's prefix check, has stable status for nine models: `claude-fable-5-2`, `claude-mythos-5-2`, `claude-fable-5-1`, `claude-mythos-5-1`, `claude-opus-5-6`, `claude-opus-5-5`, `claude-sonnet-5-6`, `claude-sonnet-5-5` and `claude-haiku-5-5`. Its platforms, all stable, are the Claude API, Amazon Bedrock, Amazon Bedrock (bedrock-runtime), Claude Platform on AWS, Claude Models on Google Cloud (Anthropic managed and Google managed) and Microsoft Foundry. The `"drop_block"` setting used as the quick remedy still requires the beta header `thinking-binding-controls-2026-08-01`.